The case-organization skill, part of the AI Lawyer plugin for Claude, organizes work in AI Lawyer into cases. It does four things: it creates a case for a matter, moves chats and documents into that case, sets standing instructions, and reports what a case holds. It is one of five skills that the plugin's Claude marketplace listing names.